`API_TIMEOUT_MS` is an environment variable that sets how many milliseconds each Claude Code request attempt can wait for the API's response headers. Its default is `600000`, and it governs the main loop as well as all subagents. The limit stops at the headers: once they arrive, this variable places no bound on how long the streaming response runs. Python Agent SDK applications pass it through `ClaudeAgentOptions.env`.

```python
from claude_agent_sdk import ClaudeAgentOptions

options = ClaudeAgentOptions(env={"API_TIMEOUT_MS": "120000"})
```